The `matter-briefing` skill in the litigation-legal plugin of Anthropic's claude-for-legal repository has a staleness rule based on the matter's `last_updated` field. If that date is more than 30 days old, Claude is told to do two things. It flags the staleness at the top of the briefing, and it suggests running the following command after the meeting to capture whatever is discussed, where `[slug]` identifies the matter:

```
/litigation-legal:matter-update [slug]
```